**Q: My CRM is connected to Claude.ai, so I assumed Claude can only work from what's in there. Our quarterly targets live in a separate document, though. Am I stuck with a generic analysis?**

No, the CRM doesn't have to be the only input. When you build a sales report in Claude.ai, you can add context that your CRM doesn't capture, and Claude uses it to tailor the analysis to your business. Your targets document is a good case: upload the Q4 sales goals file in the same conversation where you ask for the Q4 report. Claude then works from both the live CRM data and the goals you provided.